**SMS Campaigns and SMS Consent compared**

The Zoom Number Management API has two tags, or groups of operations, that deal with SMS. The Number Management reference in the Zoom plugin of Anthropic's `anthropics/knowledge-work-plugins` repository lists both. Each uses three paths: a collection, a single item, and the phone numbers attached to that item. They differ in which methods those paths accept. The names in parentheses below are operation IDs.

| Action | SMS campaigns | SMS consent policies |
|---|---|---|
| Collection path | `/number_management/sms_campaigns` | `/number_management/sms_consent` |
| List | GET (`listAccountSMSCampaigns`) | GET (`ListSMSConsents`) |
| Create | none listed | POST (`CreateSMSConsent`) |
| Delete | none listed | DELETE (`DeleteSMSConsents`) |
| Item path | `/number_management/sms_campaigns/{smsCampaignId}` | `/number_management/sms_consent/{consentId}` |
| Get one | GET (`GetSMSCampaign`) | GET (`GetSMSConsent`) |
| Update | none listed | PATCH (`UpdateSMSConsent`) |

For campaigns themselves the inventory offers reading only. Consent policies can be created, updated and deleted, and the delete operation sits on the collection path, not the item path.

The phone number paths are closer in shape. At `/number_management/sms_campaigns/{smsCampaignId}/phone_numbers`, POST (`assignCampaignPhoneNumbers`) assigns a phone number to the campaign and DELETE (`unassignCampaignPhoneNumber`) unassigns it. At `/number_management/sms_consent/{consentId}/phone_numbers`, POST (`AssignPhoneNumbersToConsent`) assigns numbers to the policy and DELETE (`UnassignPhoneNumbersFromConsent`) unassigns them. The consent path has a third method, GET (`ListConsentPhoneNumbers`), which lists the numbers assigned to the policy. The inventory shows no matching GET on the campaign path.